**`McpAgent`**

`McpAgent` is Cloudflare's wrapper for MCP (Model Context Protocol) servers on Workers, imported from `agents/mcp`. As Anthropic's `build-mcp-server` skill describes it, the wrapper handles the streamable-HTTP transport, session routing and Durable Object plumbing (it uses Durable Objects for session state). The developer's code touches only `this.server`, which is the same `McpServer` class from the SDK. For that reason the skill's `tool-design.md` and `server-capabilities.md` apply unchanged.

```typescript
import { McpAgent } from "agents/mcp";
```